**Q: I just added the Claude widget to my Android phone and hit the mic button for the first time. A message about recording popped up. Did I do something wrong?**

Nothing went wrong. The first time you use voice dictation from the microphone button on the Claude Android widget, a brief explanation appears describing how automatic recording works. It is an expected part of first use, so read it to learn how the feature records your speech. Separately, you might be asked for voice permissions if you haven't already granted them. The microphone button's job is to start a new chat with Claude and begin dictation. The widget is available on Android 8.0 Oreo and above.